**`ANTHROPIC_IDENTITY_TOKEN_FILE` and `ANTHROPIC_AUTH_TOKEN` in Linked billing**

`ANTHROPIC_IDENTITY_TOKEN_FILE` names the file that holds the federation JWT. It is one of the federation settings, kept in environment variables, with which SDK and CLI code authenticates as the operator service account in Linked billing (beta; bills Claude API requests to a customer's organization). That account is the developer's own identity for billed requests. With the settings in place, the Python SDK client is constructed without arguments:

```python
import anthropic

client = anthropic.Anthropic()
```

`ANTHROPIC_AUTH_TOKEN` serves cURL requests to the Claude API instead and holds the service account's access token.